Dele maintains a Rust library and approves dozens of build and test commands an hour in Claude Code. Those commands already run isolated from most of his files and network, so the constant confirmations feel redundant.

The Claude Code setting `sandbox.autoAllowBashIfSandboxed` fits. It is a Boolean allowed in any settings file: user, project, local, or managed. Set to `true`, it puts the sandbox in auto-allow mode, where Claude Code runs most sandboxed Bash commands without a permission prompt.

```json
{
  "sandbox": {
    "enabled": true,
    "autoAllowBashIfSandboxed": true
  }
}
```

Dele should still expect some prompts. A command that can't run in the sandbox goes through the regular permission flow. The environment variable `CLAUDE_CODE_SUBPROCESS_ENV_SCRUB` turns auto-allow off, so he should check for it if prompts persist. In v2.1.345 and later, the setting also doesn't approve commands in auto mode.